**Format of `allowed_domains`**

`allowed_domains`, the field that limits the results of the Messages API web search tool to named sites, takes a list. Each item is a bare domain, written without `https://`, such as `csagroup.org` or `canada.ca`. Listing a domain also covers its subdomains, so they don't need entries of their own.

```json
{
  "type": "web_search_20260209",
  "name": "web_search",
  "allowed_domains": ["csagroup.org", "canada.ca"]
}
```